Pointing an AI agent at a Model Context Protocol (MCP) pull request and posting its response is not the feedback the project wants, because the aim is high-signal input. A drive-by comment generated by AI gets deleted, and its poster gets banned. The prohibition covers public issues and discussions as well as pull requests, it includes replies along with comments, and disclosure creates no exception. It is set out in the MCP AI Contribution Policy.